**I'm building a form where people paste in long text, and I'd like to know its size in tokens before I call Claude. Possible?**

Yes. The token counting API estimates a request before you send it, which suits a check like yours. Treat its result as an estimate of the request's size. After you make the real call, look at the `usage` field: every Claude API response includes it, and it reports what that request consumed. The two serve different moments, with the token counting API used ahead of sending and `usage` read afterward. Both help you see how close you are to the context window, the total text the model can reference for a response, including the response itself.